A team that runs its own GitHub server can still get Claude's automated pull request reviews. The standard enablement steps only cover repositories on github.com, so a self-hosted instance is connected through a different process: the GitHub Enterprise Server (GHES) setup flow for Claude Code's Code Review feature, described in "Claude Code with GitHub Enterprise Server." The organization needs a Team or Enterprise plan, and one with zero data retention enabled can't use the feature.